**How an agent's tools appear in the `anthropic_beta_agents` data source**

The Anthropic Terraform provider, installed from the Terraform Registry as `anthropics/anthropic`, is in public beta and manages an Anthropic organization and its Claude Managed Agents resources as code. Its `anthropic_beta_agents` data source returns agents in a read-only list named `items`, and every agent in that list has a `tools` list of its own.

An entry of `items.tools` has three nested attributes, all read-only: `agent_toolset_20260401`, `custom` and `mcp_toolset`.

The first of them, `items.tools.agent_toolset_20260401`, divides into two parts. One is `default_config`, of type Attributes, documented as the "Resolved default configuration for agent tools." The other is `configs`, which is an Attributes List and therefore holds entries.

Within each `configs` entry there is one nested attribute per tool, eight in total:

- `bash`
- `edit`
- `glob`
- `grep`
- `read`
- `web_fetch`
- `web_search`
- `write`

Two of these show what a tool config looks like from the inside. The `bash` config has exactly two read-only attributes: a Boolean called `enabled`, and `permission_policy`, of type Attributes, which is the permission policy for tool execution. The `edit` config has the same pair. Written out in the schema's dotted notation, the Boolean for the `bash` tool sits at `items.tools.agent_toolset_20260401.configs.bash.enabled`, and the policy for the `edit` tool sits at `items.tools.agent_toolset_20260401.configs.edit.permission_policy`.

Because the provider is beta pre-release software, Anthropic warns that there may be breaking changes that require updates to a configuration.